Seven platform listings carry stable support for letting Claude operate a browser run by your application. On Google Cloud, Claude Models qualify in both the Anthropic managed and the Google managed form. Amazon Bedrock, Amazon Bedrock (bedrock-runtime), and Claude Platform on AWS are covered, as are Microsoft Foundry and the Claude API. Claude Managed Agents is an exception and does not currently offer the feature, which is the browser use tool (`browser_toolset_20260801`).